**Q: Archiving a workspace gave me a 409. How do I find the specific error?**

Read `error.details.error_code` in the response body. For Archive Workspace (`POST /v1/organizations/workspaces/{workspace_id}/archive`) in the Claude API's beta organization API, the endpoint-specific code paired with HTTP status 409 is `storage_attached_during_archive`.

Compare that nested field against the exact string `storage_attached_during_archive` instead of relying on the status number alone, because this endpoint can also return the Claude API's general HTTP errors. The endpoint has one other specific code, `sandbox_egress_restricted`, which arrives with status 403 in the same `error.details.error_code` location.